Oren maintains an optional Model Context Protocol (MCP) add-on for warehouse inventory tools. His test plan covers only the newest protocol release paired with the newest build of his add-on, yet his users run older clients and older builds.

His add-on is an MCP extension, an optional addition to the specification, and SEP-2133 (Final, created 2025-01-21) sets a firm requirement here. Extensions MUST consider and account for backwards compatibility in their design along two lines: across core protocol versions, and across versions of the extension itself. The extension framework is purely additive to the core, but that does not make each individual extension compatible automatically.

Oren's design has to account for peers on a different core protocol version and for peers on an earlier release of his extension. A breaking change MUST use a new extension identifier. SEP-2133 is a historical record, so the current specification has the final word.